**A new Claude doc starts out private**

When Claude drafts a document for you in Claude Docs, it begins private to you as its creator. Letting teammates in takes a separate step, and that step can't be done from the Claude app for iOS or Android, where sharing settings can't be changed. Docs follow the same sharing route as other artifacts, the items saved in Claude's Artifacts tab. With the doc open, click "Share."